Radio producers use a show-notes generator that calls Claude Opus 5.6 through the Messages API. Its parser assumes a fixed layout: one reasoning entry, then the answer in position two. Some episodes crash it and others publish blank notes.

The layout isn't fixed. When Claude thinks, thinking blocks come first in the response's `content`, ahead of `text` and `tool_use` blocks, but their number varies. A response can hold none, one, or several in a row. If the request uses server tools, more thinking blocks can appear after a tool result within that same response, so they aren't confined to the top. Each block holds either reasoning or a single progress update.

The fix is to walk through `content` and pick blocks by their `type`, taking the show notes from the `text` blocks wherever they sit.